Seasonal staff come and go at a ski-resort operator whose office teams use claude.ai under Claude Enterprise. The developer behind the staff-roster system wants roster changes to carry over to who has Claude and which team each person is grouped with. He searches for a dedicated enterprise user service and can't find one by that name.

User management in a Claude Enterprise organization is done with the Admin API, which manages the organization's members and groups from code. Each member has one organization role, such as primary owner, organization owner or user. Groups connect members to custom roles, and they belong to the parent organization, the level that holds a company's linked organizations.

He gets a credential first. An Enterprise Admin API key manages the organization through the APIs that its scopes cover, and the roster system uses that key to call the Admin API.